Fetching stock levels for thirty products is a set of similar operations, and grouping them into a single script run is the recommended practice where possible. The reason is speed: while that one code execution proceeds from tool call to tool call, the model is not sampled again. Avoiding the re-sampling is where the latency benefit comes from in programmatic tool calling, the Claude API feature, offered on select models such as Claude Opus 5.5, that lets Claude call tools from code.